Children's online safety law stood at different stages in different places as of May 2026. One measure was in force in the UK (the UK AADC), California's AADC, AB 2273, was enjoined, and multiple AADC-style laws in other states were either pending or in force. Two items were marked for follow-up: where *NetChoice v. Bonta* currently stands, and the frequently changing status of KOSA and other federal bills on the subject. This picture comes from the Product Legal Currency Watch in Anthropic's claude-for-legal product-legal plugin.